**New to this. I'm trying to get Claude Code talking to the Intuit Developer Platform, but no login window ever pops up. Which part of the Intuit Developer plugin is supposed to help?**

Use `connect-to-intuit-developer-platform`. According to the Intuit Developer plugin's listing in the Claude marketplace, that component connects Claude Code or Codex to the Intuit Developer Platform and diagnoses platform-session access. A missing login window is one of its named uses. The listing also recommends it for the first connection, for browser MCP OAuth, and for a `needs-auth` state, so it fits both your initial setup and the symptom you describe.